**Clearing an old claude.ai sign-in from Claude Code**

Someone who previously used Claude Code with a claude.ai account should clear that sign-in ahead of connecting to their agency's Claude for Government gateway (early access) for the first time. The order matters, since logging out afterwards discards the gateway sign-in as well. Two tools do the job: in VS Code, the **Claude Code: Logout** command, and in a terminal, `claude auth logout`.